`search_vehicles` is the one tool named on the Turo listing in the Claude marketplace on claude.com. It appears alone under the listing's Tools heading. Turo is the plugin for searching Turo car rentals with Claude, covering the inventory of cars that Turo's community of hosts offers.